Adding `--debug` to any command of `ant`, the command-line interface for the Claude API, makes the tool print the exact HTTP request it sent and the exact HTTP response it received. Both headers and bodies are included. The flag is global, so it is not tied to one resource and works with models, messages, agents and the rest. API keys are redacted in what it prints.

```bash
ant --debug models list
```